**Q: I saw a colleague's Claude Code show the plan in a side panel after typing `/plan`. Why don't I get that?**

The plan sidebar has three conditions. First, `/plan` can open Claude's plan in a sidebar only with Claude Code v2.1.346 or later. Second, your session has to start in fullscreen mode. Third, the terminal must be at least 110 columns wide.

If your version is older, your session didn't start in fullscreen mode, or your terminal is narrower than 110 columns, you won't see the sidebar. In a session without it, prefixing a prompt with `/plan` enters plan mode. In a session with it, `/plan` leaves you in your current permission mode, so Claude can take any action that mode allows, edits included, while it plans.